When a plugin marketplace refers to too many outside plugin sources, or to ones that are too large, validation through the Claude Enterprise Plugins API can fail with the same error again after a retry. This is a caveat on the usual advice for this error, which is to send the request again later. In the report from Validate Plugin Marketplace Archive, the error appears in `manifest_error_code` as `marketplace_validate_deadline_exceeded`.